While writing data models for an internal tool, a backend developer needs to label the thing that comes back when his code asks who belongs to a group. He is unsure whether the object stands for the whole group or for one of its members.

In the Claude Compliance API, the endpoint he is working with is List Compliance Group Members:

```
GET /v1/compliance/groups/{group_id}/members
```

The object defined for it is `MemberListResponse`, and Anthropic's API reference describes it as "Group member for compliance responses." The word "List" in the name could suggest a collection, but the description settles his question: a `MemberListResponse` represents a group member. He therefore maps `MemberListResponse` to the member concept in his own code, and treats the group as the thing that `group_id` identifies in the request path.